**Prompt cache breakpoints on the tau2-bench retail harness**

Prompt cache breakpoints mark where a reusable prefix of a Claude API request is cached. Anthropic added two of them to the public tau2-bench retail harness on September 8, 2026: one on the system prompt, the other on the latest message. As shipped, that harness sends the entire conversation uncached every turn. Across all 114 tasks, with Claude Sonnet 5 at default effort and three runs per configuration, cost per task fell from $0.223 USD to $0.062 USD, or 72%. Those costs cover the agent's and simulated user's tokens and exclude the judge.